An activity ID cannot be used to request an inclusion proof from the beta Access Transparency log. The Compliance API's inclusion endpoint works by position, and the proof it returns is tested against the bytes of the event as retrieved from the Activity Feed. A verifier that has the event therefore already has both inputs. The number to send as `leaf_index` is found on that event under the name `transparency_log_leaf_index`.